**Q: Both tokens for our Claude Enterprise MCP tunnel have an "Expires in" field, so I'm treating them the same way. Any reason not to?**

They share two traits: each is shown only once at creation, and each gets its lifetime under **Expires in**. The lifetimes work differently. A setup token, which lets its holder add or revoke a certificate authority on the tunnel, expires after 1 day unless the Owner selects 7 days. A connect token, which a tunnel client uses to connect, lasts for the lifetime the Owner selects, and its expiry date should be recorded so that you can track it.

Guard the connect token closely, because any tunnel client that connects with it can receive any request for the tunnel.